Not every feature at `api.anthropic.com` may be used with protected health information (PHI), even after the paperwork is done. An organization needs a signed Business Associate Agreement (BAA) and HIPAA enablement, and it must then keep PHI to features that Anthropic's feature eligibility table shows as eligible. Within those bounds, the Claude API can process PHI while supporting the organization's HIPAA compliance. Anthropic's name for this data handling arrangement is HIPAA readiness.